To see who created an API key in your Anthropic organization, look the key up by ID with an Admin API key and read the nested object holding an `id` and a `type`. In the example response that object is `{"id": "user_01WxYzAbCdEfGhJkMnPqRsTu", "type": "user"}`. It sits under the `created_by` field of the `APIKey` object that the Admin API's Retrieve API Key endpoint, `GET /v1/organizations/api_keys/{api_key_id}`, returns.